**Q: How wide is the side panel for an MCP App in Claude? Is it a fixed size?**

No, users can resize it. The side panel, which shows your MCP App beside the conversation on web and desktop, starts at roughly half the chat area's width by default. A user can shrink it to around 320px, so test your layout at that narrow end as well as at the default.

The panel also has icon buttons along its top. From there, the user can move on to full screen or return to the conversation. The side panel isn't available in every organization or conversation, so not every user will see your app in it.